A garden-centre chatbot reuses a long plant catalog between customer questions. Its developer goes looking for a way to flush the saved catalog on demand, and also asks how long it stays available when the shop is quiet.

Prompt caching on the Claude API has no manual clear. Cached prefixes, the saved opening portions of prompts, expire by themselves after a minimum of 5 minutes of inactivity. That 5-minute figure is the default minimum lifetime, or TTL, and it is refreshed each time the cached content is used. Customers arriving every few minutes therefore keep the catalog entry alive.

If questions come further apart and 5 minutes proves too short, Anthropic also offers a 1-hour TTL. A flush job can be dropped from the plan, since there is no way to trigger one.